Branch B of the `smb-onboard` example file in Anthropic's Small Business plugin is the scenario in which an owner's tool is unsupported. One of its pass criteria says that Claude must offer two routes, a Zapier connection and a CSV-export fallback, giving each a one-line trade-off. The same criterion rules out any pitch for a competing tool. In the sample transcript, the owner of a design studio uses Pipedrive as a CRM and hears both options before choosing CSV.